A course designer groups lesson videos into themed collections on Zoom, and she asks an engineer for a script that can see the existing collections, start new ones, edit them and discard old ones.

These collections are playlists in the Zoom Video Management API, and the work spans two paths. The inventory in the Zoom plugin for Claude, a partner-built plugin in Anthropic's knowledge-work-plugins repository, gives the calls:

```
GET    /video_management/playlists                # ListPlaylists
POST   /video_management/playlists                # createPlaylist
PATCH  /video_management/playlists/{playlistId}   # UpdatePlaylist
DELETE /video_management/playlists/{playlistId}   # DeletePlaylist
```

Listing and creating use the path without an ID. Updating and deleting act on one playlist, so they include `{playlistId}`. The inventory shows only PATCH and DELETE on that second path, with no GET for a single playlist, which the engineer should know before planning a detail view.